When you are unsure whether Claude Opus 5.6 accepts a server name used with the MCP connector, let the API decide by sending one test request with that name. A failure comes back as a 400 error that states the naming rules, which tells you what a replacement must look like. For conversations that start fresh, put the new name in two places: `mcp_servers` (Java and PHP: `mcpServers`; C#: `McpServers`; Go: `MCPServers`) and `tools` (C# and Go: `Tools`).